**Sleep, refetch, compare: holding off until a batch ends (Rust)**

Before reading outputs from Claude's Message Batches API, a Rust program waits for the batch to end. Each round of waiting pauses for a while (60 seconds is one choice), asks the API for the batch again, and assigns the answer to the same `batch` variable so that the next check sees current data. The Anthropic Rust SDK loop exits when `processing_status` equals `MessageBatchProcessingStatus::Ended`.

```rust
let mut batch = batches.create(requests).await?;
while batch.processing_status != MessageBatchProcessingStatus::Ended {
    tokio::time::sleep(std::time::Duration::from_secs(60)).await;
    batch = batches.retrieve(&batch.id).await?;
}
```